**Handoff note: which `ant` login is your default Terraform block using?**

Priya, before you take over our Claude API infrastructure, here is the habit of Anthropic's Terraform provider that is easiest to miss.

Our configuration manages organization resources and Managed Agents resources together, so it splits access between provider blocks. Organization resources and data sources name an aliased admin block in their `provider` line. Anything with no `provider` line falls to the unaliased default block, and its Managed Agents resources go into whichever workspace that block's credential acts in. That workspace has to exist before you plan.

The default block sets `organization_id` and nothing more, so it borrows its credential from the environment: a federation profile in `ANTHROPIC_PROFILE`, for instance, or the active `ant auth login` profile. At a terminal, the active profile should be a workspace login. Run `ant profile activate default`, or `ant auth login --profile default` if you have no profile by that name yet.

We also reach a second organization through its own aliased block, which uses the research profile and ignores every other credential:

```hcl
provider "anthropic" {
  alias           = "research"
  organization_id = var.research_organization_id
  profile         = "research"
}
```

The catch is that every login makes its profile the active one. Once you run `ant auth login --profile research`, the default block picks up the research profile as well, unless an environment variable comes earlier in the credential lookup order. Since that profile belongs to a different organization, the provider stops with an error before any plan or apply. Running `ant profile activate default` puts things back.